A support operations manager named Tomás has a large pile of product manuals, and his staff keep asking the same questions about them. He wants something on Databricks that answers questions from those documents. He also expects to run several agents later and will need one to coordinate the others.

Both needs match the `databricks-agent-bricks` skill, which ships in the Databricks plugin for Claude. The skill is for creating Agent Bricks, and it names two kinds. Knowledge Assistants (KA) handle document Q&A, which covers the manuals. Supervisor Agents handle multi-agent orchestration (MAS), which covers the coordination he has in mind for later.

Tomás adds the Databricks plugin from the Claude plugin marketplace with "Add to Claude," and `databricks-agent-bricks` comes with it as one of the included skills.